**Letting a blocked command through once or always**

To permit a blocked terminal command a single time in Claude Code, press `ctrl+x o`; to permit it always, press `ctrl+x y`. These shortcuts respond to a prompt that shows up when auto mode has blocked an action and Claude has stopped without carrying it out. Anthropic's changelog lists this prompt to allow an action that auto mode blocked among the additions in Claude Code 2.1.347.